**Near-baseline accuracy in less time**

One setting in a Claude API latency eval came within a point of the baseline's accuracy while running faster and cheaper. The baseline was Opus 5.5 at medium effort: 98.4% correct, 6.2s median, 11.8s at the 90th percentile, $0.0377 per task. Going all the way down to Haiku 5.5 at low effort left only 90.4% correct. The setting that reached 97.5% with a 4.0s median, 8.7s at the 90th percentile and $0.0201 per task was Sonnet 5.5 at high effort, as the Claude Cookbook reported on November 2, 2026.